An online travel agency routes all its Claude traffic through an in-house proxy that throttles requests. The ceilings were typed into a config file a year ago, and nobody is sure they still match reality.

Hardcoded values drift when Anthropic adjusts an organization's limits. The Rate Limits API, part of the Claude Admin API, solves this for gateways and proxies: the proxy reads the current limits when it starts and reads them again on a schedule. The numbers then come from the platform itself.

In Python, with Admin API credentials, the refresh job can run this at startup and on each scheduled tick:

```python
client = anthropic.Anthropic()

for entry in client.organization.rate_limits.list():
    for limit in entry.limits:
        print(f"{entry.group.type} {limit.type}: {limit.value}")
```

The proxy stores those values in place of the constants from the config file.